Tomás is building a Model Context Protocol (MCP) server for a small print shop. It needs two things from customers: their choice of paper size, and a card payment. He wonders whether one kind of prompt can cover both.

It cannot, and MCP elicitation (the feature through which servers ask users for information via the client) offers two modes for this reason. Form mode, `"form"`, collects structured data in-band with optional schema validation, and that data is exposed to the client. It fits the paper size. URL mode, `"url"`, sends the user to an external URL for an out-of-band interaction, and apart from the URL itself the data is not exposed to the client. It fits the payment, since payment credentials are barred from form mode.

URL mode was introduced in the `2025-11-25` MCP specification, and its design may change in future revisions.